# Gluing old answers into one long prompt in a dog-training app

Owners using a dog-training app ask about a puppy's habits and then press a button for more detail. The Rust backend handles that button by pasting Claude's earlier answer into a fresh prompt string under the heading "You said earlier".

The Anthropic Rust SDK (in beta) continues a conversation without string pasting. With `params` built by `MessageCreateParams::builder()`, there are three steps: send the request, add the reply and the next user message to the parameters, then send again.

```rust
let reply = client.messages().create(&params).await?;
let params = params
    .add_message(reply)
    .add_message(MessageParam::user("Tell me more."));
let reply = client.messages().create(&params).await?;
```

`create` receives `&params`, a reference, which leaves the parameters available for the next line. `add_message` accepts the reply as it was returned, and the reply goes in before the owner's new message.